Claude Fable 5.2, a model for demanding reasoning and long-horizon agentic work, supports all five levels of the effort parameter and defaults to `high` in the API. Its adaptive thinking is always on, which makes effort the main control for thinking depth, latency and cost. Begin at `high`, where most of the capability gain is already present. Move up to `xhigh` for the hardest long-running coding and agentic work once a gain has been measured, or down to `medium` or `low` where evals show quality holds. Claude Mythos 5.2 follows the same recommendations.